**Q: Aren't the Monday and Friday business pulses basically one report sent on two different days?**

They aren't meant to be. The business-pulse skill in Anthropic's Small Business plugin describes its two scheduled presets as "Same skill, different framing," and it insists that the two are genuinely different documents. The difference shows in how each one opens. Monday should lead with the week's commitments and the single most important thing to act on. Friday should lead with what actually happened against what was expected. The skill puts the failure case this way: "A Friday recap that reads like a Monday brief is a Monday brief sent on the wrong day."